**Getting in the door for a self-hosted agent server**

A logistics company wants its route-planning agents to run on a server that its own infrastructure team operates. A newly hired platform engineer is asked to set this up and doesn't know whom to ask.

The product is self-hosted Claude Managed Agents, and access comes by request. A company that doesn't have it yet contacts its Anthropic account team.

The engineer should first check whether that request has already been granted. People who belong to a Claude Console organization with access have a shorter route: sign in to the Claude Console at https://platform.claude.com and switch to that organization. An engineer who belongs to several organizations should make sure to pick the one that has access.